A stdio MCP server that is allowlisted by name only gets blocked in Claude Code when the list also includes a command-based entry, since stdio servers then have to match a `serverCommand` entry. Remote servers follow a parallel rule: a single `serverUrl` entry in the list means each remote server has to match one of the URL patterns. These rules govern the `allowedMcpServers` setting.